Two different 400 errors in Claude Managed Agents (beta) trace back to defaults of `limited` networking in cloud environments. If the rejected request defines an environment with `packages` to preinstall, `allow_package_managers` must be set to `true`, and this holds even when the registries already appear in `allowed_hosts`. If session creation is what fails, check whether the agent or any agent it can delegate to declares an MCP server whose host is unlisted. That failure happens while `allow_mcp_servers` is `false`. Neither flag is on unless you set it.